**If I'm willing to wait, will the API eventually compile any schema?**

*Latency doesn't matter for our overnight job. I figured a giant, deeply nested schema for Claude structured outputs would just be slow rather than fail.*

Patience doesn't remove the ceiling. The Claude API compiles your JSON schemas, and as a final limit it enforces a compilation timeout of 180 seconds. A schema can pass the explicit check (at most 256 tools with `strict: true` in a request) and still reach the timeout if its compiled result is very large.

It may also exceed the internal limits on compiled size, which returns a 400 error with `Schema is too complex for compilation.` Either outcome has the same fix: reduce the schema's complexity. Some rules and limits differ on Claude 5.5 and earlier models.